The failover logic in a comic-script writing tool treats every unsuccessful response alike and moves to the next cloud on its list. A refusal from `claude-fable-5` on Claude Platform on AWS therefore leads to a retry on Claude Models on Google Cloud (Anthropic managed), with the refusal's credit token attached.

Fallback credit, which avoids a second caching charge when a refused request moves to another model, is in beta on both platforms (header `fallback-credit-2026-07-01`). A token still works only where it was issued, so the second platform returns a 400 `invalid_request_error`:

```text
fallback_credit_token: was issued on a different platform
```

The developer has two choices. Refusals can be handled separately, with the retry staying on Claude Platform on AWS and using a permitted fallback model there. If the request must go to the other cloud, it has to leave the token out.